The `Left on this machine:` notice in Claude Code names files whose uncommitted changes were excluded when `claude --cloud` uploaded a local repository bundle. On macOS, Linux, and WSL, the upload excludes such changes to some credential and key files, such as `.env`, `*.tfvars`, `id_rsa`, and `*.pem`, and to files that a git filter such as Git LFS manages. The session starts with the committed version of each, or without the file if none is committed. Native Windows differs: uncommitted changes to tracked files upload as they are, credential and key files included. Stashing a file before starting the session keeps its edit out.